`anthropic.BetaSessionResourceDeleteParams` carries the `SessionID` when the Anthropic Go SDK detaches a resource from a Claude Managed Agents session (beta). A resource is an item attached to the session, for example an uploaded file. The resource's own ID does not go in this struct; it is the positional argument of `client.Beta.Sessions.Resources.Delete`, directly after the context.

```go
if _, err := client.Beta.Sessions.Resources.Delete(ctx, resource.ID, anthropic.BetaSessionResourceDeleteParams{
    SessionID: session.ID,
}); err != nil {
    panic(err)
}
```